A brand manager for a children's clothing shop fears that a chatbot might be tricked into saying something offensive to a parent. Tidio faced that worry when selecting an AI partner for Lyro, its customer service agent: safety and reliability were its main concerns. In Anthropic's customer story, Tidio CTO Marcin Gwizdała said of the Claude models Tidio evaluated, "Claude consistently follows instructions and adheres to prompts better than alternatives we tested." He said Claude's built-in safety guardrails make it "extremely difficult to jailbreak," meaning hard to manipulate into ignoring its rules. His confidence rested on two layers together: with Claude's guardrails plus Tidio's own additional security layers, he said, "we're confident our Lyro agent won't generate harmful or inappropriate responses to customers."